Some indirect support exists for the idea that a light prompt review closes much of a quality gap during a Claude model migration. On one eval in an earlier cost-reduction program, cells that had received the review scored far higher than cells where only the model had been swapped. That result was not a measurement of the down-left re-probe, which retests one cheaper model-and-effort cell after the prompt climb, so it should be read as suggestive there. The review in question is the pre-grid mechanical audit.